**Checking model access before Claude Code updates on a gateway**

Requests through a Claude apps gateway can begin failing after developers update Claude Code if a policy or the provider account doesn't permit the newest Opus and Sonnet that the gateway offers. An administrator avoids this by verifying that access first or by pinning other versions. The reason is a change in v2.1.352: earlier releases start developers on Opus 4.7, whereas v2.1.352 and later default to the gateway's newest Opus and point the `sonnet` alias at its newest Sonnet. This applies to developers who sign in with `/login`, who begin on Opus just as on Claude Enterprise plans.